Three moves separate an idea from a runnable session on Claude Managed Agents, the service in which Anthropic hosts the agent: define the agent, set up the environment where it works, and try it in a live test session. A guided interview walks a developer through all three, and it may offer a ready-made quickstart template once if the described job fits one. To start that interview, the developer enters this command with no argument:

```
/claude-api managed-agents-onboard
```